**Suppose a workload has to run under zero data retention. Would I have to give up getting tool parameters fragment by fragment as Claude writes them?**

No. What you're describing is fine-grained tool streaming on Claude Platform, in which the API forwards a tool's input without buffering or validating the JSON first. The feature is eligible for zero data retention (ZDR), so a ZDR workload can set `eager_input_streaming` to `true` on its user-defined tools and stream the request to `/v1/messages`.

The eligibility has one condition: restrictions apply to Covered Models. Check whether the model named in your request is one of the Covered Models before relying on ZDR for it. Model support is a different question, since every model supports the feature itself.